For a hackathon demo, a student wants Claude's commentary on a robot soccer match to flow in the background while the main program keeps tracking the ball. The least possible code is the priority.

With the Anthropic Java SDK, the shortest route is an asynchronous stream and a lambda. Calling `async()` on the default synchronous client switches to asynchronous execution, and `subscribe()` accepts a lambda that receives each chunk of the response:

```java
client.async().messages().createStreaming(params).subscribe(chunk -> { IO.println(chunk); });
```

Here `client` comes from `AnthropicOkHttpClient.fromEnv()`, and `params` is a `MessageCreateParams` holding the prompt, model and token limit. `IO.println` is the JDK 25 form of `System.out.println`.

The lambda covers chunks only. If the demo must also react when the commentary ends or breaks off, it needs one addition: either an `AsyncStreamResponse.Handler` passed to `subscribe()`, or a call to `onCompleteFuture()` after `subscribe()`.